A developer maintains an agent that cleans up cloud storage for a video studio. Until now, the model's habit of pausing to ask served as an informal brake before deletions. He has just added text to the system prompt to make the agent stop less, and he is thinking about dropping the confirmation dialog from his app too.

The dialog should stay. Anthropic's "Finishing work" text for Claude Fable 5.2 tells the model to be persistent and to proceed when it notices itself offering to wait. With that text in place, Claude Fable 5.2 asks for permission less often. For that reason, Anthropic advises developers to keep their own confirmation step for risky or irreversible actions.

For this agent, listing and sorting files can run uninterrupted, while a permanent deletion still waits for a person to approve it in the application.